The Escalation rules in the fictional runner-infra triage example of Anthropic's oncall-kit separate two cases. All runner classes being down, or queue age blocking every merge, is page-severity per `ONCALL.md`. A provider stockout, where the cloud provider is out of a machine type, gets only a business-hours ping plus status communication. The stated reason is that "paging won't make machines exist."